**Running `curl` does not bypass Claude Tag's network rules**

A `curl` command or a `fetch` call that Claude executes while working on a Slack thread gets no special way out of the sandbox. Its host must be permitted by a credential's allowed websites, by an allowed domain entry, or by the network access setting of the environment; otherwise the request is stopped. What enforces this in Claude Tag is Agent Proxy, which holds sandbox code to the same rules as the other outbound requests it receives.